Amara, a platform engineer, wants AI code review whose commands run in a cloud sandbox rather than on her company's build machines. She tried a setting that moved the model loop off her job, then found the tools were still executing there.

That setting, `CREW_RUNTIME=managed` in the `pr-review-crew` quickstart of anthropics/claude-quickstarts, is an adapter to Claude Managed Agents, and it leaves every tool running in the user's own job. For a native build, with each step's tools in the cloud sandbox, the quickstart's README points to a notebook in the claude-cookbooks repository.

The notebook is titled "Unblocking Code Review with Claude Managed Agents" and sits at `managed_agents/CMA_review_pull_requests.ipynb`:

```text
https://github.com/anthropics/claude-cookbooks/blob/main/managed_agents/CMA_review_pull_requests.ipynb
```

It builds the same steps as the crew's Agent SDK notebook, which finds, proves and fixes, natively on Managed Agents.